`client.beta.environments.list()` and `client.beta.environments.retrieve()` are the lookup calls for Claude Managed Agents (beta) environments in the Python SDK. An environment is the sandbox configuration that sessions reference when they start. The `list` call returns the environments, and `retrieve` takes one environment ID and fetches that specific environment.

```python
# List environments
environments = client.beta.environments.list()

# Retrieve a specific environment
env = client.beta.environments.retrieve(environment.id)
```